**Wrapper docs versus Windows/native references for the Zoom Meeting SDK on Unreal**

A developer integrating Zoom meetings into Unreal Engine has two bodies of documentation to consult, and the Meeting SDK Unreal Guide assigns each a different job. That guide belongs to the Zoom plugin, a partner-built Claude plugin in Anthropic's knowledge-work-plugins GitHub repository, and it deals with integrating the Meeting SDK's Unreal Engine wrapper, exposed to both C++ and Blueprint.

| | Unreal wrapper docs | Meeting SDK Windows/native references |
|---|---|---|
| Role in the guide's advice | Mapping docs | Reference for base semantics |
| Place in the sequence | Read first | Used afterward to cross-check behavior |

For the wrapper docs, the guide reports coverage of get-started, integrate, PKCE auth, error codes and a reference landing page. Its capture of the API reference amounts to a single page that consolidates the wrapper reference.

Some questions are specific to the wrapper. The guide tells developers to validate that the wrapper version is aligned before they write code, and to confirm whether a method offered in the C++ wrapper is also offered in the Blueprint wrapper. Questions of behavior go further. In the guide's words: "Treat wrapper docs as mapping docs, then cross-check behavior against Meeting SDK Windows/native references for base semantics." A developer following that advice reads the wrapper documentation for the mapping and then verifies what the call does in the Windows/native material.